`{"type": "agent_toolset_20260401"}` is a single entry in an agent's `tools` list that enables the prebuilt tools of Claude Managed Agents (beta), among them bash, file operations and web search. An agent should have only the tools it needs, so the entry accepts a `configs` list for switching individual tools off. This Python SDK value keeps the toolset and disables the two web tools.

```python
tools = [
    {
        "type": "agent_toolset_20260401",
        "configs": [
            {"name": "web_search", "enabled": False},
            {"name": "web_fetch", "enabled": False},
        ],
    },
]
```